Archived workspaces stop all requests, so deleting a user profile that was attached to them takes a Claude Platform workspace that remains unarchived. The delete of the end customer's profile might still return a `400`; read its message and do what it says, since it may state how long to wait before trying again. Even after success, one trace stays on each archived workspace and can't be cleared: the deleted ID in `user_profile_id`.